Scaled to zero a minute ago, the server pods of a ticket-resale platform's self-hosted Claude Managed Agents deployment are running again. The engineer doing the rollback on Kubernetes scales them down once more and watches them return. The cluster is managed by Argo CD.

Automated sync explains the symptom. A tool such as Argo CD can undo the changes made during a rollback and restart whatever was stopped. Its automated sync has to be turned off before the dispatcher and servers are stopped and the old charts are deployed.

Sync stays off until two conditions both hold: everything is running again, and the tool's source matches what was actually deployed. For the ticket platform, the engineer disables automated sync, completes the redeploy, updates the source that Argo CD follows so that it describes the old release, and only then switches sync back on.